Which programming language a custom skill's code can use depends on where the skill runs. For chat on claude.ai, the choice is whatever the code-execution environment offers, while Claude Code can use any language installed on the user's machine. Claude runs this code as it follows the skill. The files are stored beside `SKILL.md`, within the skill's own folder, in a folder named `scripts/`. A chart-rendering skill inside a plugin would have this path:

```text
my-plugin/skills/render-chart/scripts/render.py
```